Priya has just inherited a folder of model tests from a colleague who moved to another team at her logistics company. The README reads well, but she has no idea where problems might hide or how to look for them in an orderly way.

The audit checklist in Anthropic's eval-audit-and-sweep skill, from the anthropics/cwc-workshops repository, gives such a review a structure. It sorts its checks on an eval, a suite that scores model outputs, into four groups, each with its own question. Task design asks whether the questions are right. Harness design asks whether the scaffolding is right. Metrics hygiene asks whether cost and latency are being measured correctly. Grader design asks whether the scoring is right. The checks are written as direct instructions to Claude, and for each one Claude is told to look at the eval's actual code, config and data, not just its README.